**Everything worked in my demo against an open-source repo. I swapped in our company's private one, the Claude Managed Agents session got created, and then the clone broke. What changed?**

Your demo most likely had no GitHub token, which a public repository tolerates and a private one does not. On the `github_repository` resource that mounts a repository into the session sandbox, `authorization_token` is an optional field. Leave it out for a private repository, though, and the clone fails, and that failure comes after the session has been created. A successfully created session is therefore no proof that the code arrived. Add `authorization_token` to the resource, with a token that has the `repo` scope, which cloning private repositories requires. Managed Agents is in beta, and a fine-grained personal access token with minimum permissions is the recommended kind.